"Failed to join session", shown with no error details by the Zoom Video SDK on Linux, has four causes according to the troubleshooting guide in the Zoom plugin for Claude:

1. The JWT token is invalid.
2. The session name does not match the `tpc` claim in the JWT.
3. The SDK credentials are wrong.
4. The token has expired.

Regenerating the JWT is the fix that the guide gives. A related message, "Authentication failed", gets different advice: verify the SDK_KEY and SDK_SECRET values used when the JWT is generated.